**Subagents as a caching technique**

A subagent, spawned by the main agent loop to handle a sub-task, is the way to bring a cheaper Claude model into an agent without losing the prompt cache. On the Claude API a cache belongs to one model and does not carry over a model switch, and no cache-preserving form of a switch exists. The main loop therefore stays on a single model for the whole session, where its cached tools, system prompt and messages remain usable, while the cheaper model does its work in the subagent.